**Q: Production client, Claude Managed Agents, custom tools. SDK runner or hand-written event loop?**

That depends on approvals, call length, language and workflow runs. For a client that real users depend on:

- Use the SDK's session tool runner when none of the calls needs approval.
- Start from the "Reference: Custom Tool Loop" pattern, written for Python and TypeScript, when a tool has the `auto` or `always_ask` permission policy, since both involve approvals.
- Use that same reference loop for calls longer than the runner allows. The runner gives a call 325 seconds, which Go's `ToolTimeout` changes.
- Use it as well in any language other than Python, TypeScript or Go, the three whose SDKs include the runner.
- Use a loop that follows runs when the session starts workflow runs.